`GeneratedFileRetrieveResponse` is the object that the Claude Compliance API returns from `GET /v1/compliance/apps/chats/generated-files/{claude_gen_file_id}`, the metadata endpoint for files the assistant created via tool use. It has seven fields. Two of them, `id` and `filename` (the file's display name), are always strings, and the remaining five can be null.

```
id: string
claude_chat_id: string or null
created_at: string or null
filename: string
md5: string or null
mime_type: string or null
size_bytes: number or null
```